Claude Docs lets you ask Claude to add a chart, diagram, graph, or timeline to a doc instead of pasting in screenshots. Claude pulls the data from your connected apps and builds the chart in the doc. Charts and diagrams don't update on their own, even when the data comes from a connected app like Salesforce or Google Sheets. To refresh one, ask Claude to pull the latest data.